**Q: Processor or controller: how does the privacy-legal dpa-review skill choose, and what if it can't tell?**

The dpa-review skill in anthropics/claude-for-legal tells Claude to settle the direction before anything else. If a customer is sending its Data Processing Agreement (DPA), your organization is the processor, and the review uses the playbook's "When we are the processor" table. If you are sending a DPA to a vendor, or reviewing the vendor's DPA, your organization is the controller, and the "When we are the controller" table applies. When the direction is unclear, the instruction is to ask the user. The skill gives its reason plainly: "Getting this wrong inverts every recommendation."